**Step-down retries and server tools on the Claude API**

The step-down retry pattern on the Claude API recovers from a rejected fallback credit retry, the case in which the API rejects the credit token sent while falling back after a refusal. It works through progressively simpler retries. The pattern carries a second goal beyond getting past the rejection: it is meant to recover without running server tools twice, which is a pitfall of this recovery.